Matching major versions is a condition for loading a self-hosted Claude Managed Agents backup on Kubernetes: the restore tool and the database server must agree. A load that errors isn't simply rerun. You fix the cause, remove the second database with `DROP DATABASE <database>_restored;`, recreate it, and load once more. The load pipes the backup, decrypted by `age` with your backup key, into `pg_restore`:

```bash
age -d -i cma-backup.agekey cma_server-<old-version>.dump.age \
  | PGSSLMODE=require pg_restore -d '<connection-string-for-restored-database>' --no-owner --exit-on-error
```